Chat, video, ZVA and scheduled callback are the four kinds of native iOS integration that the Zoom plugin's `contact-center/ios` skill addresses, and the skill lists four services in the Zoom Contact Center SDK for iOS whose names match them. The Zoom plugin is a partner-built Claude plugin for Zoom integrations. In the order the skill gives them, the service names are:

```
chatService
zvaService
videoService
scheduledCallbackService
```